**Python 3.13+ and UV as prerequisites**

The following command installs the UV package manager, as given in a Claude marketplace plugin listing:

```
curl -LsSf https://astral.sh/uv/install.sh | sh
```

UV is one of two items under that listing's minimum requirements, and the other is Python at version 3.13 or newer. The plugin that needs both is Windows-MCP, an MCP server that bridges large language models and the Windows OS.